Multi-turn chat with the Claude API in Rust grows the original params one message at a time. First confirm that Claude's reply is fit to keep: one that came back empty, was refused or was cut off in a tool call should not enter the history. A usable reply goes in, followed by the user's new text. Anthropic's beta Rust SDK does both through `add_message`:

```rust
params.add_message(message).add_message(MessageParam::user("..."))
```